**Glossary: terms that appear in message thread errors and limits**

These entries apply to message threads, the Messages API beta (header `message-threads-2026-08-12`) in which a create request stores a conversation on the server and continue requests send only the new messages.

**Fingerprint.** A record of the fixed fields that the API stores with a thread and compares with later requests. It sits beside the thread's other contents, which are the conversation sent to the model and the create request's `system` and `tools`.

**Fixed field.** A field that must keep the value stored with the thread. A request with a different value returns 400 `thread_fingerprint_mismatch`, with the offending fields named in the error message. Changing one requires a new thread.

**File reference.** The only form in which a thread holds a file. The file itself has to stay available while the thread is in use.

**In flight.** The state of a continue request that is still running. A second continue from the same response `id` returns 400 `thread_continue_in_flight`, typically because the client's earlier attempt hasn't ended. The client either lets it finish and continues from its response `id`, or replays, which means sending the full conversation in a new create request.

**`signature` on a `compaction` block.** A mark added only by compaction on demand, a feature that threads don't support. Sending such a block with `thread` returns a 400 error, and so does setting the `compaction` parameter. The feature's `compact-2026-09-04` beta header alone is still accepted on a thread.

**`pause_after_compaction`.** A setting of the `compact_20260112` edit, which compacts at a token threshold. Its default is `false`. Threads accept the edit only with the setting at `true` and without `instructions`, on the Claude API, Claude Platform on AWS, and Claude in Microsoft Foundry. Every other form returns a 400 error.